# Reference card: environment variables and the inference provider

A self-hosted Claude Managed Agents server reads different environment variables depending on `inference.provider`, the setting that selects where model calls go. This card sorts the Anthropic, AWS, and Azure variables.

| Variable | When it counts |
| --- | --- |
| `ANTHROPIC_API_KEY` | Authenticates to the Claude API under the default provider, `anthropic` |
| `AWS_PROFILE`, `AWS_ACCESS_KEY_ID` | Can supply the credential under `bedrock` on a workstation |
| `ANTHROPIC_FOUNDRY_API_KEY` | Holds a Microsoft Foundry API key under `foundry` |
| `AZURE_TENANT_ID`, `AZURE_CLIENT_ID`, `AZURE_CLIENT_SECRET` | Describe a Microsoft Entra ID service principal under `foundry` |

**Ignored variables.** Once the provider is anything but `anthropic`, no Claude API key is required, and `ANTHROPIC_API_KEY`, `ANTHROPIC_AUTH_TOKEN`, and `ANTHROPIC_BASE_URL` do nothing. The exception is a model gateway whose key you direct the server to take from one of them.

**AWS.** Amazon Bedrock calls are signed by whatever the AWS SDK's default credential chain finds, and that may be a task role or a pod identity rather than a variable.

**Azure.** For Entra ID, `ANTHROPIC_FOUNDRY_API_KEY` stays unset. The server then obtains a token for a service principal, an Azure Kubernetes Service workload identity, or a managed identity. Whichever it is needs an Azure role on the Foundry resource that permits calls to its model deployments.

**Delivery.** Docker Compose installs must pass every credential variable and file to the server. On Kubernetes, the Foundry key belongs in the `cma-server-upstream` Secret, which has a different name when the server values file sets `earlierNames: true`.